**The project `id` in Compliance API project details**

`id` is the project identifier returned by the "Get project details" endpoint (`GET /v1/compliance/apps/projects/{project_id}`) of the Claude Compliance API. It is an opaque string. More than one prefix is in use, namely `claude_proj_` and `chan_`, so identifiers should be compared as whole strings. A project's kind should be read from the boolean `is_coordinated`, which is true when the project's conversations are remote sessions and false when they are chats.